**When a user must approve a headers helper**

Whether a user has to approve a headers helper setting in Claude Desktop on 3P depends on where the value came from. Values from the Enterprise Admin Console, an MDM profile or the local configuration file take effect without approval. Values returned by a bootstrap server wait for the user's consent, except when the bootstrap server's address was set by machine-scoped device management. This rule covers the `headersHelper` and `headersHelperArgs` fields of `managedMcpServers` entries, and the key that overrides the default is `trustBootstrapDelivery`.